A translation service has a publisher switching plans from Enterprise Frontier Safeguards (EFS) to zero data retention (ZDR) on Claude Platform. The team's offboarding script reroutes requests and then clears the eligibility flag on the customer's record, as it does for every departing customer. For this publisher, the second step is a mistake.

A single eligibility mark on the user profile covers both EFS and ZDR. Clearing it to end EFS would also take away the mark that ZDR depends on. A platform that will serve the customer with ZDR keeps the mark and only moves their traffic off EFS.

The script needs a branch. For the publisher, it sends requests through the workspace for ZDR traffic, unless the rules for stopping ZDR apply, keeps sending the user profile ID, and leaves the mark untouched.